Getting Anthropic's Skills notebooks running locally begins with fetching the code:

```bash
git clone https://github.com/anthropics/claude-cookbooks.git
cd claude-cookbooks/skills
```

A virtual environment is advised next, made with `python -m venv venv` and activated with `source venv/bin/activate`, or with `venv\Scripts\activate` on Windows. Dependencies come from `pip install -r requirements.txt`. Running `cp .env.example .env` produces the file where the developer adds `ANTHROPIC_API_KEY`, and `jupyter notebook` opens the notebooks. This sequence is the installation procedure of the Claude Skills Cookbook.